An app deployed on several clouds can plan on the same terms for streamed reasoning status lines in most places. The Claude API, Claude Platform on AWS, Amazon Bedrock, Microsoft Foundry and both variants of Claude Models on Google Cloud (Anthropic managed and Google managed) each offer them in beta, through the Messages API, for "All models". The exception to check is the `bedrock-runtime` endpoint of Amazon Bedrock, which names its models individually. These status lines are called thinking titles, and the feature overall works on Claude 4 and later models.